An application that runs computer use through the `computer_20250124` tool needs a tool change as part of its move to Claude Haiku 5.5. If it runs on Amazon Bedrock, it has two working targets, and `computer_20251124` is the extra one available there. The general replacement for the old tool when calling Claude Haiku 5.5 through the Messages API is the toolset named `computer_toolset_20260801`.